A coordinator's `system` text in Claude Managed Agents (beta) has two mechanisms to cover once a `{"type": "self"}` roster and workflows are both enabled. For delegation, it tells the agent to give each independent sub-question to a copy of itself and then to verify and combine the reports. For workflows, it names the point at which a workflow run, which handles work with many pieces, should start. In Python:

```python
system="You are a research assistant. When a request splits into independent sub-questions, delegate each to a copy of yourself, one self-contained task per copy, then verify and combine their reports. When a request needs dozens of sources read, start a workflow run that reads them in parallel and combines the findings."
```